The `web_fetch` URL rule in Claude Managed Agents (beta) restricts the tool to URLs that have already appeared in the session. It lowers the chance that injected text builds a URL carrying private data, but it does not remove the risk: end-user text, search results, fetched pages and custom tool results can all add URLs. Keep `allowed_domains`, the tool's list of permitted sites, set as well. The Messages API has a similar URL validation rule, though its list of sources differs.